**Q: Connectors, skills, plugins: do I need to rebuild them after the unified Claude switch?**

No rebuilding is needed. On Claude Enterprise, your connectors, skills and plugins carry over to unified Claude, the experience that brings chat and Cowork together. The exception to watch is local tools: some of them need the Claude desktop app open on your computer. Tasks run in the cloud, but that requirement still holds, so leave the desktop app open when your work depends on such a tool.

This applies where unified Claude is offered. It isn't yet available for organizations using zero data retention for Claude Code, the HIPAA-ready configuration, or customer-managed encryption keys.